`FileImageSource` is the image source type in the Claude API C# SDK that refers to an image by its Files API id. You assign it to the `Source` property of an `ImageBlockParam`, the content block that carries an image in a message. It is one of three types that `Source` accepts. The remaining two are `Base64ImageSource`, which holds base64-encoded image data, and `UrlImageSource`, which holds a web address.